During a code review at a firm that makes classroom software, Nadia asks why camera pictures are fetched from the participant while presented screens are fetched from somewhere else. She would rather see one approach for both.

The Zoom plugin's video-sdk/windows skill explains why the Zoom Video SDK for Windows treats them differently. Each user has one video stream, so `user->GetVideoCanvas()` is the way to reach it. A user can have multiple share actions, which is called multi-share, so the code uses the `IZoomVideoSDKShareAction*` delivered to the `onUserShareStatusChanged` callback. An `IZoomVideoSDKShareAction` object represents one specific share stream and contains its share status, type and rendering interfaces.

```cpp
IZoomVideoSDKCanvas* canvas = user->GetVideoCanvas();
IZoomVideoSDKCanvas* shareCanvas = pShareAction->getShareCanvas();
```

The first line gets the canvas for video and the second gets it for a share. Subscribing through `user->GetShareCanvas()` does not work for remote screen shares.